**Doesn't leaving out `thinking:` mean no thinking?**

*That's how it worked for me on Claude Opus 4.8. I pointed the same Ruby code at Claude Opus 5, still with no `thinking:` argument, and a colleague says it's now thinking. Is she right?*

She is. The default changed with Claude Opus 5, where thinking is on by default. When you omit `thinking:` from `client.messages.create` in the Ruby SDK, Opus 5 runs adaptive thinking, exactly as though you had sent:

```ruby
thinking: { type: "adaptive" }
```

What you remember was correct for Opus 4.8 and Opus 4.7: on those models, omitting the parameter meant no thinking. An unchanged request thus behaves differently once the model becomes Opus 5, and an absent `thinking:` can't be relied on there to keep thinking off.